Leads of Model Context Protocol (MCP) groups, including the Facilitators who lead Interest Groups, have recordkeeping and recruiting duties under SEP-2149 (Final, created 2025-01-15). Each Lead maintains the group's documentation. Each also keeps a members list and the respective access list in https://github.com/modelcontextprotocol/access. Beyond records, Leads are expected to proactively recruit and retain a broad, representative membership that spans organizations and perspectives. The rule holds for Working Groups and Interest Groups equally.